**If Claude is tied up for an hour and my Claude Code task repeats every 10 minutes, do I get a burst of six runs afterward? What about after resuming a closed session?**

No burst in either case, because session-scoped scheduled tasks don't catch up on missed fires. When the scheduled time passes during a long-running request, the task fires a single time once Claude is idle, however many intervals went by.

After `claude --resume` or `claude --continue`, a restored recurring task skips the runs that fell while the session wasn't running. Its next run is the first one due after you resume. Jitter, the delay Claude Code adds to recurring tasks, applies to that run as well.